Reading a short passage aloud is how a nonprofit tests whether Claude has learned its voice. If a phrase doesn't sound like the organization, the user points to it and gives feedback before approving, because Claude saves the voice guide only after the sample is confirmed. Next comes an offer to share the guide with teammates and to list it on the records map made by /where-things-live, which lets the plugin's other skills draft in that voice. These steps finish the /org-voice-guide skill in Claude for Nonprofits, used in Claude Cowork.